**Turning Ruby tool classes into an MCP server**

After tools such as `GetAlerts` and `GetForecast` have been written as subclasses of `MCP::Tool`, they need a server to expose them to Model Context Protocol (MCP) clients. With the MCP Ruby SDK, the classes go into a `tools` list, alongside a name for the server, a version string and the capabilities it offers to clients. The constructor that accepts these values is `MCP::Server.new`:

```ruby
server = MCP::Server.new(name: "weather", version: "1.0.0", tools: [GetAlerts, GetForecast], capabilities: { tools: {} })
```